`strictKnownMarketplaces` (an allow list) and `blockedMarketplaces` (a block list) are Claude Code managed settings keys that limit which plugin marketplaces people in an organization can add. An Owner or Primary Owner adds one or both to the managed settings JSON in Organization settings, and the lists also apply in Claude and Claude Cowork. Allow list matching is case-sensitive, so enter the GitHub organization name exactly as GitHub shows it. A source on both lists is blocked.